**A live view can't show a URL being typed out**

An interface that tries to display Claude's browser arguments character by character during a streamed response will see them appear in one step. The full `input` for a call, for example the target of a `navigate`, comes in a single `input_json_delta` event, already complete. Each member call behaves this way because the browser use tool, `browser_toolset_20260801`, supports whole-input streaming only.